**Verifiable answers to document-based questions**

When Claude answers a question from documents, the person reading the answer may need a way to verify it. Detailed source citations serve that need, and Claude can be set up to provide them. A developer looking for this setup can turn to the Claude Cookbook, whose March 2024 recipe on the topic is simply titled "Citations".